Kenji leads a small platform team and has set aside an afternoon to type out test requests for a new Claude prompt. After six entries he has run out of ideas and wonders whether hand-writing is the only option.

It is one of two. The Claude Academy course "Claude with Google Cloud's Vertex AI" names two ways to create an evaluation dataset, the set of inputs fed into a prompt to test its performance: assemble it manually, or generate it automatically using Claude. For the automatic route, the course writes a Python function that sends Claude a prompt describing the kind of tasks wanted, an example of the output format and the number of entries. It suggests a faster model such as Haiku for that job, because the result is test data rather than production output.